When a Model Context Protocol (MCP) server on version 2026-07-28 answers `resources/list` successfully, it wraps the payload in a JSON-RPC envelope. The envelope has three fields: the version marker `jsonrpc: "2.0"`, a `RequestId` in `id`, and a `result` whose type is `ListResourcesResult`, the object that contains the resources themselves. This whole successful reply is named `ListResourcesResultResponse`, while `ListResourcesResult` refers only to the inner part.